**`allowed_tools` versus `disallowed_tools` in the Claude Agent SDK**

`allowed_tools`, a field of `ClaudeAgentOptions` in the Python Claude Agent SDK, governs permission prompting only. It does not decide which tools are available to the agent. The Claude Cookbook notebook "The observability agent" (September 12, 2025) flags this as important: actual restriction requires `disallowed_tools`. Its options therefore carry both fields, where `mcp__github` refers to the GitHub MCP (Model Context Protocol) server.

```python
ClaudeAgentOptions(
    allowed_tools=["mcp__github"],
    disallowed_tools=["Bash", "Agent", "WebSearch", "WebFetch"],
)
```